A long-session tutoring app caches a large course syllabus and trims old history as chats grow. The team wants to know what survives when a refused turn moves to another model through server-side fallback, the Claude API beta enabled by `fallbacks` and the `server-side-fallback-2026-07-01` header.

The prompt cache doesn't transfer. Each cache belongs to one model, so the fallback model gets no read from the first model's cached syllabus. With preserved thinking, any thinking blocks that the fallback model can't read are absent from what it uses to answer.

Other settings follow the request. Every attempt runs under the request's `service_tier`, and both compaction and context editing carry over. One gap needs handling in the app: when a summary is declined, it does not fall back to another model.